A travel-booking startup is adding a dropdown to its internal admin panel so staff can choose which Claude model reorganizes the trip-planning agent's memory. The developer started by listing every model name he could remember, and now he needs the real set.

The reorganizing job is a dream, a research preview feature of Claude Managed Agents on the Claude API that builds a new memory store from an existing one and past session transcripts. Thirteen models support dreams:

- Claude Fable 5.2, Fable 5.1 and Fable 5
- Claude Opus 5.6, Opus 5.5, Opus 5, Opus 4.8 and Opus 4.7
- Claude Sonnet 5.6, Sonnet 5.5, Sonnet 5 and Sonnet 4.6
- Claude Haiku 5.5

His dropdown should offer only these. The chosen model's ID, for example `claude-haiku-5-5` or `claude-sonnet-4-6`, goes in the `model` parameter when the dream is created.